**I assumed the self-hosted Managed Agents server had no license of its own, since it's part of Anthropic's platform. Is there a specific agreement I should read?**

There is one. The server software of self-hosted Claude Managed Agents is licensed under the "Software License Agreement: Claude Managed Agents Server". You can read its text at https://www.anthropic.com/legal/self-hosted-managed-agents-license. The server, `cma-server`, is the component that you run on your own infrastructure: it serves the Managed Agents API, runs the agent loop, and stores agents, sessions, and each session's history. Access to the download itself is requested through your Anthropic account team.